**Onboarding memo: your first preserved-thinking migration report**

You will be reviewing a partner team's application on the Claude API, which runs Claude Sonnet 5.5. That model has preserved thinking: earlier `thinking` blocks stay usable only if the system prompt, tools and prior messages are replayed unchanged. Your job is to find where their harness (the code that builds each request) makes edits, and to plan the fixes.

Put three items at the top of the report before any findings: the scope, the quality bar and the baseline. You will probably have no measurement on the first day, and writing "pending Step 2" in the baseline slot is acceptable until that later step of the workflow fills it in.

Fill in those items from the partner's request and their repository first. If the request names two directories, those directories are the scope. Whatever the request and the code leave open goes to the harness owner as a question.

Expect to talk to that owner often, since the workflow is built to be interactive. Capturing real request bodies, picking a test slice and running each live replay all require their participation or sign-off. They are also the only person who can say whether an edit is intended by the product.

When you list the causes, give each one a severity tier, from Tier 0 (not an edit) to Tier 4 (stop doing it). The tier describes the cause, such as a date re-rendered into the system prompt, and never one particular conversation. Order the work by tier first. Use the amount of reasoning lost only to order causes that share a tier.